**Q: Everything in my Slack GIF moves at a constant speed and it looks mechanical. Does slack-gif-creator have something for smoother movement?**

Yes, the `core.easing` module. Anthropic's slack-gif-creator skill (anthropics/skills repository) provides its `interpolate` function for smooth motion instead of linear motion. You first compute progress `t` from 0.0 to 1.0, using the frame index `i` and the frame count `num_frames`. Then you pass `t` to `interpolate` along with a start value, an end value and the name of an easing.

```python
from core.easing import interpolate

# Progress from 0.0 to 1.0
t = i / (num_frames - 1)

# Apply easing
y = interpolate(start=0, end=400, t=t, easing='ease_out')
```

Seven easings are available: linear, ease_in, ease_out, ease_in_out, bounce_out, elastic_out and back_out.